Claude Cowork and Claude Code are both in use inside Thomson Reuters, according to Anthropic's July 8, 2026 article about the company. Product, operations and business teams across Thomson Reuters use Claude Cowork for process automation and light prototyping. Employees use Claude Code to get up to speed on code bases and to build long-running agents.